**Flicker-free rendering in the Claude Code terminal**

Users who want Claude Code, Anthropic's agentic coding tool, to draw without flicker were given an opt-in mode in release 2.1.89. The mode renders on the alt-screen and uses virtualized scrollback. It was introduced behind an environment variable, and a user chooses it by setting `CLAUDE_CODE_NO_FLICKER=1`.